**Q: I added a paragraph to my Claude API prompt telling the agent to work more economically. Behavior changed just as I hoped, but total cost stayed flat. How is that possible?**

The paragraph may be consuming its own saving. A standing directive rides along on every request, so it has to net positive against its token mass, meaning the tokens it adds each time. Charge the edit for those tokens at the real cache-adjusted price, which is what you pay given how much input is read from the prompt cache on your model.

There is a measured precedent: a 650-character directive produced exactly the predicted behavior change and still only tied on cost, because its per-request mass canceled the saving. Do that arithmetic before calling an edit a win.